Most of Priya's week as an account manager at a small design studio goes to client calls. When she opens Claude to draft a follow-up proposal, she keeps retyping what was said, because the details sit in the transcripts and notes from those calls. She wants Claude to have that background available.

The plugin meant for this is Krisp, which is listed in the Claude Marketplace on claude.com. Its one-line description reads "Add your meetings context via transcripts and notes." In other words, the material it brings to Claude is the written record of meetings: the transcripts and the notes.

To get it, Priya opens the listing at https://claude.com/marketplace/plugins/krisp and selects the "Add to Claude" link, which opens in a new tab.